**The `/` command menu in Claude Code**

The `/` command menu is the list of slash commands that Claude Code opens when you type `/` inside a session. It shows the commands available to you, and it narrows while you type: each letter entered after the `/` filters the list further. Commands control Claude Code from within the session, for example to switch models, manage permissions or clear context. A command is recognized only at the start of your message, and any text after the command name becomes its arguments.